**`Couldn't read your Zed keymap` and `Your Zed keymap is a symbolic link`**

Both messages come from Claude Code's `/terminal-setup` command run in Zed. `Couldn't read your Zed keymap, so it was left unchanged.` means Claude Code was unable to read `keymap.json`, for example because of file permissions. `Your Zed keymap is a symbolic link, so it was left unchanged.` means `keymap.json` links to another file. Neither case modifies the keymap. Each message also names the file's path and includes the keybinding block, which you can copy into the top-level array yourself.